A researcher feeds very long transcripts to Claude Code and depends on a large context window, the amount of text the model can hold at once. After an update she opens the model list and sees that the size label next to Opus has gone. She fears the window has shrunk and starts splitting her files into pieces.

She can stop splitting them. Claude Code 2.1.283 (September 25, 2026) changed the `/model` picker's Opus row and the Default model's name to drop the text "(1M context)" where Opus already has a 1M context window. The release changed the label only, and the window itself was unchanged.

She selects the Opus row in `/model` as before and loads her transcripts whole.